**After unpausing on self-hosted Claude Managed Agents, I plan to send each session a "stop what you were doing" message. Will the agent read that before it acts?**

You can't count on it when a session has an unfinished turn. If the session's last model call failed or returned empty, your new message can cause the server to repeat that call, and the agent can then call tools before it has read what you sent. A tool result that arrives late or arrives again can likewise restart a failed model call.

Archiving the session, which is irreversible, blocks both paths. If you want to keep the session, hold back your applications and your own workers until you have ended those unfinished turns after the unpause.